**How to set up, deploy and inspect an app with the Vercel plugin in Claude Code**

The Vercel plugin for Claude Code provides three slash commands, meaning commands typed with a leading `/`. The steps below take them in the order of setup, release and review.

**Step 1: Initialize and link.** Run the setup command. It initializes the Vercel CLI (Vercel's command-line interface) and links your project.

```
/vercel-setup
```

The plugin's marketplace listing on claude.com states that Vercel CLI authentication and project linking are handled automatically by the plugin.

**Step 2: Release the application.** Run the deploy command when the code is ready to ship.

```
/deploy
```

Keep the destination in mind before you type it: `/deploy` pushes your application to production.

**Step 3: Review the logs.** Run the logs command to see what the deployment recorded.

```
/vercel-logs
```

This command does two jobs. It fetches the deployment logs, and it analyzes them.

The names are worth memorizing exactly. Two of the commands carry the `vercel-` prefix: `/vercel-setup` for CLI initialization and project linking, and `/vercel-logs` for fetching and analyzing logs. The command that pushes to production has no prefix and is written simply as `/deploy`.